A finance journalist reading a preview wants the executive's exact words behind a guidance claim and the article behind an analyst upgrade. The report template of S&P Global's earnings-preview-beta skill requires both in its Appendix, the table that sources each claim.

A claim from an earnings call transcript needs the verbatim excerpt sentence in italics (`excerpt` class), the transcript name (`transcript-ref` class) and its `key_dev_id`. A claim from Kensho search results needs the key finding, the search query used and a clickable URL to the original source, which is mandatory for every Kensho-sourced claim:

```html
<a href="[URL]" target="_blank" class="src-url">[Source Title]</a>
```

In the report body, she will find management quotes as `<blockquote>` elements inside the executive thesis narrative, never under a separate heading.